**Briefing: interpreting and calibrating results from the k12-teacher-skills rubrics**

*Subject.* The evaluation rubrics in the GitHub repository anthropics/k12-teacher-skills score K-12 classroom materials generated by language models. Learning Commons and Anthropic present them as a living framework that rests on extensive literature review and expert input, and they say they intend to revise the criteria as the field learns more and receives feedback. The rubrics are published openly so that developers, researchers and practitioners of AI in education can examine the standards, reuse them and help make them better.

*How scores are organized.* The `Bucket` field assigns each criterion to a top-level category. The four values are `P` (Pedagogy), `R` (Rigor), `O` (Output/Formatting) and `M` (Model Scaffolding).

*How to read scores.* Each criterion is scored independently of the others. A failure on `R2`, for example, carries specific information about cognitive demand, which is more than a verdict that the output was poor. The evals README advises that, depending on their situation, teams consider following each criterion's pass rate over a suite of prompts instead of relying on aggregate scores. Its reason is that an aggregate pass rate can hide meaningful gaps.

*How to keep judging accurate.* When a language model acts as the judge, the README calls calibration an important part of using the criteria effectively over time. It names two levers: changing the `What pass requires` field, which states the scoreable pass condition, and tuning the prompt given to the judges. Teams may also create separate judges whose prompts give fuller instructions for a single criterion. The suggested process is a simple loop of partnering with education practitioners or researchers.